**Q: Every request through our MCP tunnel logs `tls handshake failed`. How can I tell whether the tunnel still trusts our certificate authority?**

Print the CA fingerprint from your install, and compare it with **Certificates** on the tunnel's page. For MCP tunnels in Claude Enterprise, an Owner or Primary Owner opens that page from **Organization settings > Tunnels** in claude.ai. If the CA isn't active there, the fix depends on the reason:

* **Your own CA was never added:** Ask an Owner to add it to the tunnel.
* **The CA was revoked or has expired:** Replace the tunnel's CA.

If the CA is active, check for an underscore in the route name, an expired server certificate, or your own certificate missing a requirement.